**Am I right that Claude Cowork can work with files on my own computer, and not just with things I paste into a chat?**

Yes. Anthropic describes Claude Cowork, its desktop agent for people such as analysts, lawyers, account executives and marketers, as meeting "work where it already lives." Its April 29, 2026 article names three places. The first is local files and folders, which is the case you are asking about. The second is connected apps, with Slack and Google Drive given as examples. The third is the browser. So a folder on your machine is one of the places Claude Cowork operates, alongside those connected apps and the web browser.